**Two outcomes of an unread stdin body**

Suppose the flags on an `ant` CLI command already cover every required field, and the remaining settings were meant to come from stdin. If `ant` misses that body, the request goes to the Claude API without it, silently, and can still succeed. A successful response therefore can't confirm that the body arrived. The visible outcome occurs when a required field lived only in the missed body: the command then usually stops with a `Required flag` error.